Someone who wants to test Claude before moving their context over can start on the free plan. The import of preferences and context from another AI provider can wait until the person is ready for it. Anthropic describes this order, trying Claude first and importing memory afterward, on its page titled "Switch to Claude without starting over."